# Worked Example: A Ping/Pong Bot on the Zoom Video SDK Command Channel (Linux)

The Zoom plugin in the `anthropics/knowledge-work-plugins` repository includes a Linux bot that greets a session and answers pings over the Zoom Video SDK command channel, the facility for custom messages between participants. Its class `BotDelegate` derives from `IZoomVideoSDKDelegate` and relies on `CommandHandler`, a helper that wraps sending and receiving.

```cpp
class BotDelegate : public IZoomVideoSDKDelegate {
private:
    CommandHandler* m_cmdHandler;

public:
    BotDelegate(IZoomVideoSDK* sdk) {
        m_cmdHandler = new CommandHandler(sdk);

        m_cmdHandler->SetMessageHandler([this](IZoomVideoSDKUser* sender,
                                                const std::string& cmd) {
            HandleCommand(sender, cmd);
        });
    }

    void onCommandChannelConnectResult(bool isSuccess) override {
        m_cmdHandler->OnConnectResult(isSuccess);
        if (isSuccess) {
            // Channel ready — safe to send commands now
            m_cmdHandler->SendToAll("{\"type\":\"hello\"}");
        }
    }

    void onCommandReceived(IZoomVideoSDKUser* sender, const zchar_t* strCmd) override {
        m_cmdHandler->OnCommandReceived(sender, strCmd);
    }

    // ... other delegate methods ...

private:
    void HandleCommand(IZoomVideoSDKUser* sender, const std::string& cmd) {
        // Parse JSON commands
        if (cmd.find("\"type\":\"ping\"") != std::string::npos) {
            m_cmdHandler->SendToUser(sender, "{\"type\":\"pong\"}");
        }
    }
};
```

Construction does the wiring. `new CommandHandler(sdk)` creates the helper, and the lambda given to `SetMessageHandler` routes each sender and command string to the private method `HandleCommand`.

When the channel reports its connection result, the helper receives it through `OnConnectResult`. A successful result triggers a broadcast of the JSON-formatted `hello` message, and a failed one sends nothing.

Suppose another participant then sends `{"type":"ping"}`. The SDK calls `onCommandReceived`, which forwards the command to `CommandHandler::OnCommandReceived`, and the registered lambda delivers it to `HandleCommand`. That method searches the string for `"type":"ping"` with `cmd.find`. The result differs from `std::string::npos`, so the bot answers with `{"type":"pong"}` through `SendToUser`. Only the participant who sent the ping is addressed by that reply.